**Q: What layout does a triage reference in the On-Call Kit follow?**

It has five parts in a set order: Symptoms, First checks, Correlation table, Known causes, and Escalation. The merge-queue example in Anthropic's anthropics/oncall-kit repository (`skills/triage/references/merge-queue.md`) writes the structure out as "Symptoms · First checks · Correlation table (every row with provenance) · Known causes · Escalation." Provenance here means that each row records how often its pattern was seen and in which incidents. The example's content is fictional, but the structure carries over, because the Mine phase of `oncall-setup` drafts a team's real reference from its own incident history in those same five parts.